When scheduling a model upgrade, a team needs to know both whether its current model works today and the earliest point at which it could be retired. For one legacy Sonnet model, the answers are yes and not before February 17, 2027. That model is Claude Sonnet 4.6 (`claude-sonnet-4-6`), released February 17, 2026 and listed as "Active (legacy)". The migration target to consider is Claude Sonnet 5.6, which is now the current Sonnet model.